The `content` of a progress update in async tools on the Claude Messages API follows two rules. A progress update is a later `tool_result` block with `status: "running"` for a slow call that the application has already answered. Its `content` should state that the work is still running. It should also hold only output that the application has not sent yet, with one exception: the job ID may appear again. For example, `Job 12: 120 of 228 tests done so far. FAILED test_login` names the job, shows that tests remain, and reports a newly found failure.